**Worked example: the life of one `npm test` under srt's MXC backend**

Suppose a Windows tool uses the Anthropic Sandbox Runtime (srt) with the experimental setting `windows.backend: 'mxc'` and needs to run a project's tests. Under this backend the MXC SDK starts the process, so `wrapWithSandboxArgv()` throws and the tool calls `SandboxManager.spawnSandboxed()`:

```typescript
const proc = await SandboxManager.spawnSandboxed('npm test', { cwd })
proc.stdout?.pipe(process.stdout)
proc.stderr?.pipe(process.stderr)
const { exitCode, timedOut } = await proc.wait()
proc.dispose()
```

**At launch,** the child receives a sealed environment. It holds a fixed set of Windows variables, the proxy settings and srt's own variables. The user's profile environment is never included, so the tests cannot count on it.

**While the tests run,** `%TEMP%`, `%TMP%` and `%LOCALAPPDATA%` lead to a scratch folder that MXC provides for this command only. A report that the tool wants to read afterwards should not go there. The host's own temp folder is an alternative, since it stays writable when addressed by its full path.

**If the tool starts more commands in parallel,** it should expect a known limitation: file I/O on the host can stall for several seconds while several sandboxed commands run at once.

**If the tool cancels the run,** `kill()` ends the command and everything that the command started.

**At the end,** `wait()` yields `exitCode` and `timedOut`, and the tool calls `dispose()`. MXC deletes the scratch folder when the command ends. Neither the host nor the next command sees files written there, and an npm or pip cache kept under `LOCALAPPDATA` does not carry over.